Consultation threads are what Claude Managed Agents uses when a session consults its advisor, the model made available mid-turn through `advisor: {type: "enabled", model}` in the `multiagent` configuration. Delivery from these consultations has two possible forms. One is plaintext and the other is redacted, so a developer working with an advisor should not assume that plaintext is the only form that arrives.